The Pixeltable plugin, listed in the Claude marketplace, offers guidance on six areas of the Pixeltable framework: tables, computed columns, embedding indexes, user-defined functions (UDFs), tool-calling agents, and integrations with AI providers. Its listing describes this as expert guidance for people building multimodal AI applications on Pixeltable's declarative table framework.